event-registration-with-payment is a skill in the Paperform plugin for Claude that builds a registration form for an event or a workshop. The form collects attendee details and takes payment. Once the form is built, the skill publishes it after confirmation. A request such as "registration form with payment" is the kind it is meant for.